**Migration note: moving a Claude Managed Agents tool from `always_ask` to `auto`**

Changing a tool's `permission_policy` from `{ type: 'always_ask' }` to `{ type: 'auto' }` changes what a TypeScript client sees on the event stream. Four parts of the client deserve a look before the switch.

**1. The gate.** Under `always_ask`, a call arrives with `evaluated_permission === 'ask'`. Under `auto`, that value appears when the server reaches no determination. A client that prompts because "this tool is configured as `always_ask`" stops working after the change, while one that tests the event's `evaluated_permission` covers both policies.

**2. Server-side denials.** With `auto`, the server can refuse a call on its own. The event then shows `evaluated_permission === 'deny'`, and `evaluation.evaluated_permission.reason_code` is `'high_risk'` or `'indeterminate'`. The agent gets an error tool result and the session carries on without waiting for the client. Such a call never enters the confirmation flow, and a `user.tool_confirmation` sent for it returns a 400.

**3. The decision function.** Calls that still evaluate to `ask` go to code that the developer writes. That function, `approve()` below, asks a person or applies the application's own rule, and it should deny when the client runs unattended.

**4. Logging.** Record `event.evaluation` (its `type` and `reason_code`) for audit, and let values that the client doesn't recognize pass through.

```ts
for await (const event of stream) {
  if (event.type === 'agent.tool_use' || event.type === 'agent.mcp_tool_use' || event.type === 'agent.custom_tool_use') {
    console.log(event.id, event.evaluation)
    if (event.evaluated_permission !== 'ask') continue
    await client.beta.sessions.events.send(session.id, {
      events: [{
        type: 'user.tool_confirmation',
        tool_use_id: event.id,
        result: (await approve(event)) ? 'allow' : 'deny',
      }],
    })
  }
}
```